**I figured being "AI fluent" meant getting the AI to do as much of my coursework as possible. Isn't that the whole point?**

No, the AI Fluency Framework taught in Claude Academy's AI Fluency for Students course points the other way. It separates two ways of using AI. Automation means having the AI do the work for you. Augmentation means working with the AI so that it adds to your own work. The framework puts its emphasis on augmentation, and it holds that augmentation is more valuable than automation in a learning context. Handing off as much coursework as possible is automation, which is the less valuable of the two approaches for a student.